**Checking requested connectors from a terminal**

From a shell, a Claude Enterprise administrator can fetch the connectors that members have asked for in claude.ai's connector directory with one command and three headers. `anthropic-version` is `2026-10-21`, `anthropic-beta` is `ce-connectors-2026-09-16` (omitting it gives a `404`), and `Authorization` carries the key.

```bash
curl https://api.anthropic.com/v1/organizations/connector_requests \
    -H 'anthropic-version: 2026-10-21' \
    -H 'anthropic-beta: ce-connectors-2026-09-16' \
    -H "Authorization: Bearer $ANTHROPIC_API_KEY"
```

This command calls List Connector Requests, a method of the Claude API's beta Connectors API.